A mock job interview app summarizes long sessions, but two things go wrong. The candidate waits while the summary is written, and afterward the interviewer has lost the exact wording of the answer it was about to critique.

On-demand compaction in the Messages API replaces earlier messages with a summary Claude writes when the application asks, and its variants address both faults. Background compaction runs the compaction request while the conversation continues on its full history, then swaps in the summary when it arrives, so the interview carries on. Keep-tail compaction summarizes the older turns and keeps the last few word for word after the summary, so the latest answer stays intact.

If the app uses the SDK tool runner, which runs the tool-use loop, the tool runner compaction helper is a method on it that sends the compaction request once the current turn and its tool calls finish.